**Allowed hosts: first step to allowing a Google host without a credential**

**Allowed hosts**, in a connection's **Edit connection** dialog in Claude Tag, is where an admin starts when a Google host should be reached without the Google Cloud identity. Remove the host from the list. If a wildcard such as `*.googleapis.com` covers it, replace the wildcard with the hosts where Claude needs the identity. If no host would remain, remove the connection instead. Do the same for every other connection and connector in the channel that covers the host. On a shared host whose paths don't name your own bucket or project, credential-free access lets Claude send data to other Google customers' projects.